Two bugs show up in a Python report for a museum network's IT office. Its test for "this control has a recommended value" is `"desired_state" in control`, which is true for every row. Its "latest result" picker takes the largest timestamp string and sometimes chooses wrongly.

Both come from how the Compliance API formats a Security posture response. Every field is always present, and a field with no value is `null`, never left out. Checking for the key tells the report nothing, so it has to check the value:

```python
has_target = control["desired_state"] is not None
```

Times carry either no fractional digits or six. `2027-02-09T09:00:02Z` is earlier than `2027-02-09T09:00:02.417305Z`, yet it sorts later as text because `Z` comes after `.`. The report should parse `evaluated_at` and `attested_at` into time values and compare those, using a parser that accepts both forms.